A digital signage player at a science museum answers visitors' questions for twelve hours straight on little memory. Its developer keeps every partial-text entry forever, fearing that a late fragment might arrive for an answer already shown or that the same answer might be announced twice.

Claude Managed Agents rules out both on a single stream connection. With live previews enabled through `event_deltas[]`, each `event_id` gets at most one `event_start`, and the buffered event is the last thing the connection delivers for that `id`. The accumulate-and-reconcile pattern depends on this: create an entry on `event_start`, append text on each `event_delta`, and delete the entry when the buffered `agent.message` with the same `id` arrives.

The guarantee is per connection, so run one accumulator for each. An errored or interrupted turn may produce no buffered event; clear leftover entries on `span.model_request_end`.